# Decision guide: who may sign off on review-control files in Claude Approvals?

Claude Approvals treats certain files as *protected* because they control pull request review. Policy files such as `.claude/approvals.yml`, the root `REVIEW.md`, and `CODEOWNERS` are among them. Work through these questions to choose a rule.

**Does an enforced rule with a `verdict` match the file?** If so, the rule covers it, and a change requires at least one person with write access. If no rule covers it, the change can need one person or nobody. A change to a policy or classifier file in observe mode can need one person. For a dependable requirement, cover the file with a rule.

**Is it acceptable for that person to be the author?** Approvals allows it. If you want someone else, use the `"!"` prefix, which keeps accounts out of a `seats` set (a rule's count of approvers and the accounts they come from):

```yaml
seats: [{ count: 1, from: [humans, "!pr/authors"] }]
```

**Does an agent work under an ordinary user account?** Such a machine user, if its account isn't `claude`, can count like a person, and it can be the one person that a protected file needs. To prevent this, subtract its login, as in `[humans, "!acme-ci"]`. The set must sit in a rule whose `paths` name the protected files and which is marked `nested: inherit`:

```yaml
# in .claude/approvals.yml, under rules
  - purpose: "Review files take a person other than the CI account."
    paths: ["**/.claude/**", "REVIEW.md", "**/CODEOWNERS"]
    nested: inherit
    verdict: { claude: comments, seats: [{ count: 1, from: [humans, "!acme-ci"] }] }
```